**Tracking provenance and skipping unusable relations**

A relation is left out of the graph when either endpoint has no canonical name or when both ends resolve to the same entity. The Claude Cookbook knowledge graph guide enforces this in Python with `if src and tgt and src != tgt`, looking endpoints up in the alias map `alias_to_canonical`. Relations that pass record their verb phrase and originating document as `predicate` and `source_doc`. Each entity in the NetworkX graph `G` keeps its kind, one-line text, distinct mentioning documents and mention count as `type`, `description`, `source_docs` and `mentions`.

```python
for r in raw_relations:
    src = alias_to_canonical.get(r["source"])
    tgt = alias_to_canonical.get(r["target"])
    if src and tgt and src != tgt:
        G.add_edge(src, tgt, predicate=r["predicate"], source_doc=r["source_doc"])

for n in G.nodes:
    G.nodes[n]["source_docs"] = sorted(set(G.nodes[n]["source_docs"]))
```